**Do custom compaction `instructions` add to the default prompt?**

*I passed `instructions` saying "keep all file paths", assuming it gets appended to the built-in summarization prompt. Is that how it works?*

No. In on-demand compaction on the Claude API (beta `compact-2026-09-04`), custom `instructions` take the place of the server's summarization prompt in full. Nothing from the server's prompt is merged with yours, so your text has to describe the whole job.

In particular, ask for text only and no tool call yourself. A summarization call that ends with `stop_reason` `tool_use` returns no `compaction` block. Your version could read: "Summarize the conversation, keeping all file paths. Reply with text only and do not call any tool."

A blank `instructions` value is treated as if you had not sent one, so the server's prompt applies.